**Will a `/goal` session just sit there until I come back?**

*I set a goal in Claude Code, it kicked off some long background job, and I went to lunch. In my experience the session waits for me. Still true?*

Not since Claude Code 2.1.236, dated August 19, 2026. When a session is idle because its `/goal` is parked behind long-running background work, it checks in on its own after 30 minutes rather than waiting for you to return. Later check-ins were described as coming at 1 hour and then 2 hours. Version 2.1.239 (August 21, 2026) also reported that repeat check-ins back off to 30 minutes, then 1 hour, then every 2 hours.